**Will this change make synchronization skip a plugin?**

A maintainer reviewing edits to a plugin marketplace for a Claude Enterprise organization can get the answer ahead of time. The Plugins API reports the skipped plugins with reasons, the plugins with warnings, and the well-formedness of `marketplace.json`, all without connecting or saving anything and without a trace on the Activity Feed. For content in a public GitHub repository, call `POST /v1/organizations/plugin_marketplaces/validate_repository`. When the repository is private or hosted elsewhere, zip the marketplace directory and send it to `POST /v1/organizations/plugin_marketplaces/validate_archive`, which produces the same report.